A veterinary supply company's iPhone app lets sales reps run Zoom product demos, and now and then it shuts down unexpectedly. The iOS engineer wants crashes to be reported and wants to know where the log files are. For native crash debugging on iOS, the Zoom plugin's "SDK Logs & Troubleshooting" reference, found in Anthropic's knowledge-work-plugins repository, uses two calls on `MobileRTC.shared()`. `setEnableCrashReport(true)` turns on crash reporting, and `getLogPath()` returns the location of the logs, which the example prints.

```swift
// Enable crash reporting
MobileRTC.shared().setEnableCrashReport(true)

// Get logs
let logPath = MobileRTC.shared().getLogPath()
print("Logs at: \(logPath)")
```

With the printed path, he knows where to collect logs for his own diagnosis or for a Zoom support escalation.